The M2Immo plugin for Claude, which searches and compares new-build homes and land in France, is made up of three parts. One is a connector named M2immoneuf, which connects to `app-promoters.m2agent.co`. The other two are skills, named `comparer-programmes-et-lieux` and `consulter-le-catalogue`, and both work with the M2Immoneuf catalogue.